**Trying a different path without altering the original conversation**

To explore an alternative approach from an existing agent conversation while that conversation keeps its own history intact, make a copy of its transcript as a separate session. The Python Agent SDK does this with the synchronous `fork_session()` function. It takes the session's UUID plus the optional arguments `directory`, `up_to_message_id` and `title`, and gives back a `ForkSessionResult`. Leaving out `directory` makes the search span every project directory.

```python
from claude_agent_sdk import fork_session

forked = fork_session("550e8400-e29b-41d4-a716-446655440000")
print(forked.session_id)
```